**Q: What does `The server has refused to renew this session's access to the model` mean, and will the session recover?**

It may. In a Claude Code self-hosted environment (public beta, Team and Enterprise plans), this message means the session's `CLAUDE_CODE_OAUTH_TOKEN` has expired and the runner got HTTP 400 when it requested a new token. The runner logs `the server has refused to renew the inference_token`, and turns in that session fail.

The runner keeps requesting a token while the session's process runs. If a request succeeds, the session shows `The server renewed this session's access to the model`. If turns keep failing, the process eventually exits, and the session shows a failure such as `The session process exited with code 1`.